**Q: I'm confused. In my TypeScript Agent SDK app, `summary` on `task_progress` messages is filled in for one background MCP call but always missing for my subagents. Is that a bug?**

It's expected, because the optional `summary` field of `SDKTaskProgressMessage` comes from a different place for each kind of task. For a subagent task, `summary` is a progress summary generated by the model, and it is populated only when the `agentProgressSummaries` option is enabled. Enable that option if you want the text for subagents.

For a backgrounded MCP tool call, `summary` is the latest progress that the MCP server reported. That text doesn't depend on `agentProgressSummaries`, which explains why it appears for your MCP call with the option off.